The developer of a moving company's quote estimator expects that, once her own encryption key is attached on Claude Platform, any feature unable to use it will vanish. She starts planning replacements for user profiles and audit logs.

She can drop that plan. With customer-managed encryption keys (CMEK), a feature whose data stays under Anthropic's key remains available; its data just isn't encrypted with the customer's key. If she would rather not use one, some of these features can be turned off in **Settings**. Not all can: the Claude Console **Feedback** option, for example, has no such setting.

Her inventory needs one more entry. Anthropic can preserve specific records in three narrow cases, and those preserved records are encrypted with Anthropic's key rather than the moving company's.